Priya writes a gardening newsletter with help from Claude Free, and she would be glad if her everyday conversations helped make Claude better. She wonders whether she has to email someone to offer them. No email is needed: on Claude Free, Pro and Max, a user can choose to allow Anthropic to use their chats and coding sessions to improve Claude, and that choice is the Model Improvement option in Privacy Settings. Once she enables it, Anthropic will use her chats, including to improve its models. One exception stays in place. Any Incognito chat she starts is not used to improve Claude, even with Model Improvement turned on, so those conversations will not count toward her contribution.